**Q: I left Computer access off in our HIPAA organization, so SSH for Claude Science is blocked, isn't it? What does that setting do?**

Leaving **Computer access** off isn't enough to block SSH in the Claude desktop app. Whether SSH is allowed is the **SSH** setting in **Organization settings > Claude Science**.

**Computer access**, in **Organization settings > Capabilities**, lets members use **Add compute** and reach their SSH machines from the web or a phone. If you do want SSH in a HIPAA organization, an Owner also turns on **Desktop** in **Organization settings > Claude Code**. Both **Desktop** and **Computer access** apply outside Claude Science as well. Claude Science isn't HIPAA eligible, so keep protected health information out of it, including on SSH machines.